# Bug ticket: the final answer never reaches the history (Claude API, Python SDK)

**Reported behavior.** A stock-lookup agent calls `claude-opus-5-6` with adaptive thinking and one tool, `get_record`. After it answers a question, the `messages` list ends with a tool result. Claude's closing answer is missing, so a second question is sent without it.

**Code at fault.** Here `send()` wraps `client.messages.create` and passes the shared `messages` list.

```python
while True:
    response = send()
    if response.stop_reason != "tool_use":
        break
    messages.append({"role": "assistant", "content": response.content})
    # ...run the tools and append their results
```

**Cause.** The last response of a turn is the one whose `stop_reason` isn't `"tool_use"`. This loop exits on that response before saving it, which drops both the answer and any thinking blocks that came with it.

**Fix.** Append first and test second. The loop still continues on `"tool_use"` and leaves on any other value.

```python
while True:
    response = send()
    messages.append({"role": "assistant", "content": response.content})
    if response.stop_reason != "tool_use":
        break
    # ...run the tools and append their results
```

With this order, a follow-up question needs nothing beyond a new user message on the same list, because the earlier thinking is already there.

**Rejected workaround.** One commenter proposed rewriting earlier messages into a shorter form before each new question. Preserved thinking, the mechanism that ties each thinking block to the content before it, rules that out. The history should grow at the end and stay unedited everywhere else. Editing or rebuilding the thinking blocks inside the tool loop would make the API return a 400 error.

**Rule added to the team's guidelines.** Any Claude agent with thinking reads content blocks by their `type`, returns each response whole, and only adds to `messages`. This bug broke the second of those three habits.